**Arrow-function fields are the wrong form for computer tools**

Assigning an arrow function to a class field is not how to implement a tool in a desktop driver for Claude. Anthropic's TypeScript SDK calls for ordinary methods, named after the tools they handle, with one spelling exception: text entry through the `type` tool goes in `type_`. These rules apply to subclasses of `BetaAbstractComputerToolset20260801`, the computer toolset class, which is in beta. A key-press method shows the form, using a `display` wrapper you supply:

```typescript
protected override async key(
  ctx: BetaToolsetCallContext,
  input: BetaComputerKeyInput
): Promise<void> {
  await this.display.press(input.text, input.repeat ?? 1);
}
```